**Q: Bug? `includeHookEvents` is `true` in my TypeScript Agent SDK code, yet my `PreCompact` hook never shows a "started" message.**

That isn't a bug. In the TypeScript Agent SDK, `includeHookEvents` adds hook lifecycle messages to the `query()` stream, but some hook events never produce an `SDKHookStartedMessage`, even with the option set. `Notification`, `SessionEnd`, `PreCompact`, and `PostCompact` are examples.

For those events, Claude Code can still send the other two message types under specific conditions. It emits an `SDKHookProgressMessage` while a command hook that runs for more than a second produces output. It emits an `SDKHookResponseMessage` only when a hook that runs in the background finishes. Your handler therefore shouldn't wait for a started message before accepting progress or response messages from these events, and it shouldn't expect a response message from a hook that doesn't run in the background.